**My `config/mcp-proxy.yaml` already has an `upstream` block for TLS. Can I paste a second one below it for an extra IP range?**

Don't add a second `upstream` key. Merge the lines into the block you have. For `mcp-proxy` in the Claude Enterprise MCP tunnel stack, list the narrowest range that covers the new address, plus each private range your other servers still use, since the list replaces the defaults:

```yaml
upstream:
  allowed_ips:
    - 10.0.0.0/8
    - 100.64.12.0/22
```

On Docker Compose, `upstream` sits at the top level of `config/mcp-proxy.yaml`. On Helm, it is indented under `gateway.config` in `values.yaml`. Then apply the change. Allow only legitimate addresses, and keep IP validation on.